**Q: I unchecked Mail.Read under Access on the Microsoft 365 card, so Claude Desktop can't read anyone's mail now, right?**

Unchecking it isn't enough. Microsoft Entra grants every permission approved for the application, whether or not Claude Desktop requests it. Clearing a **Default** read permission under **Access** on the Claude for Government Config page therefore doesn't stop Claude from reading that content.

You have two ways to block it. One is to revoke every permission that reads the content, including a `ReadWrite` one. For mail, that means `Mail.Read`, `Mail.Read.Shared`, and `Mail.ReadWrite`. Revoking involves clearing the permission on every card that uses the application, then removing and revoking it in the Entra admin center. The other way is to give a group less read access.